Five parallel rate shifts make up the stress test for a bond in the LSEG Financial Analytics Plugin's relative value workflow. Rates move down by 100 and 50 basis points (-100bp, -50bp), stay unchanged (0bp), and move up by 50 and 100 basis points (+50bp, +100bp). Price change and profit and loss (P&L) are extracted under each shift. The scenarios are run through the `yieldbook_scenario` tool, called by the `/analyze-bond-rv` command.